**Is an API key safe from scripts inside the Managed Agents sandbox?**

*The sandbox is isolated, so I figured handing the agent a key in there is harmless. Am I missing something?*

You are: code running in the sandbox can use a credential. In Claude Managed Agents (beta), the sandbox is where `bash` and the file tools run. If the agent is tricked into running a script there, that script could send the agent's key to an outside host. It could also use the key to read every customer's orders.

Three controls address this risk: storing credentials in vaults, whose secrets stay outside the sandbox, limiting networking, and requiring approvals for risky actions.